A robotics company keeps its compilers and simulators on shared build servers. Engineers still start coding sessions on their laptops by mistake, where the toolchain is missing, and then file tickets about broken builds. The administrator wants the laptop choice unavailable.

For third-party (3P) deployments, Claude Desktop v1.37937.0, released on 2026-08-25, added `disableDesktopLocalSessions`. The setting belongs in Claude Code's `managed-settings.json` file. It turns off Code sessions that run on the device itself, so the Code tab offers only remote environments such as SSH. The local choice doesn't vanish without explanation: the environment menu shows Local greyed out, with the text "Disabled by your organization". An engineer who sees that message knows the restriction is deliberate and picks a build server over SSH.